Human oversight, in the account of the EU AI Act's "high-risk" requirements given by Anthropic's Enterprise AI Transformation Guide for Life Sciences, must be built into the architecture of the AI system. People need to be able to interpret outputs and override them when needed, and they must be trained to do so. The guide also lists robustness, accuracy and cybersecurity appropriate to high-risk systems, with monitoring after deployment.